**Advisor tool: prompt caching on by default? What values does it take?**

Off by default. The `caching` parameter of the Messages API's beta advisor tool defaults to `null`. Pass an object to turn on prompt caching for the transcript that the advisor model reads, across its calls within one conversation. The shape is `{"type": "ephemeral", "ttl": "5m" | "1h"}`, so `ttl` is either `"5m"` or `"1h"`:

```json
{
  "type": "advisor_20260301",
  "name": "advisor",
  "model": "claude-opus-5-6",
  "caching": {"type": "ephemeral", "ttl": "1h"}
}
```

Treat it as a switch. The `cache_control` marker on a content block sets a breakpoint, but `caching` marks no position at all, and the server chooses where the cache boundaries fall.